Rafael, a backend developer who edits everything with modal keys, had three wishes for his terminal assistant: steadier shell commands, some sign of life during long builds, and a few more of his familiar keystrokes at the prompt.

Claude Code 1.0.48 touched each one. It moved shell snapshots from `/tmp` to `~/.claude`, and the stated purpose was more reliable calls to the Bash tool, through which Claude Code runs shell commands. It added progress messages to the Bash tool, based on the last 5 lines of command output, so a long build shows something of where it stands. Vim mode gained the `c`, `f`/`F` and `t`/`T` commands.

Looking for shell snapshots on 1.0.48, Rafael would check `~/.claude` rather than `/tmp`.